**`actor` and `resource_details` in a leaf**

`actor` and `resource_details` are the two nested fields in a leaf, the record of one event in the Access Transparency transparency log (beta, Claude Compliance API). When the served event carries them, they are objects with exactly their defined keys: `type` and `email_address` for `actor`; `type`, `id`, and `parent` for `resource_details`. `actor.email_address` and `resource_details.parent` are always `null`:

```
"actor":{"email_address":null,"type":"anthropic_actor"}
"resource_details":{"id":"msg_01HXAMPLE12345678","parent":null,"type":"message"}
```

If the event omits either object or serves it as `null`, the whole value is `null` in the leaf.